# The MCP Inspector's wider scope: eras, recipes and the threat model

The MCP Inspector is the reference developer tool for testing and debugging servers that speak the Model Context Protocol (MCP). Listing and calling tools is the usual first exercise, but three further topics shape everyday use.

The first topic is the protocol era. The Inspector distinguishes legacy operation from modern operation, the latter identified by the date 2026-07-28. The difference is visible throughout the tool: each of the Inspector's tabs changes depending on the era. Because the web, CLI and TUI clients sit on one shared core, they negotiate the era in the same way.

Recipes form the second topic. They are documented solutions to four practical tasks: bringing in client configs by import, reviewing MCP Apps, working with Docker, and hosting the Inspector on a network. MCP Apps is an official extension to the base protocol, and the Inspector renders MCP Apps in the web client.

Security is the third topic. The Inspector's threat model addresses stdio servers, secret storage, Docker, the token used by the web backend, and the daemon of `mcpdo`, the experimental connection client installed with the package. That makes five areas in total.

These topics overlap. Docker appears both as a recipe and in the threat model, and it touches secret storage as well. The Inspector keeps secrets in the OS keychain when one is available, but in a container with a mounted volume they go to `~/.mcp-inspector/secrets.json`, which is unencrypted unless a key is supplied.